**What do I need to pip install to follow the Claude Cookbook notebook on sub-questions with LlamaIndex? Just llama-index?**

`llama-index` is one of three packages. The Claude Cookbook SubQuestionQueryEngine recipe (March 1, 2024), a Python notebook that splits multi-document questions into sub-questions, begins with these commands:

```
%pip install llama-index
%pip install llama-index-llms-anthropic
%pip install llama-index-embeddings-huggingface
```

The extra two match what the notebook imports later: the `Anthropic` LLM class from `llama_index.llms.anthropic`, which it uses to call Claude, and `HuggingFaceEmbedding` from `llama_index.embeddings.huggingface`, which it uses for the embedding model.